A hobbyist novelist remembers hearing that someone once got a deal on Claude Pro. She is in no hurry to subscribe and would like to know how to catch the next one, or whether she can simply ask for it.

Asking won't work, since Anthropic has no standing discounts available upon request and its Support team cannot issue one-off discounts or coupons. Anthropic does occasionally run limited-time promotions, and these are typically announced through its official channels when they are available. The recommended way to hear about them is to follow Anthropic's official social media accounts or sign up for its newsletter. While she waits, she can use the free version of Claude, if she is in a supported location, by signing up at claude.ai with an email address.